**A desktop conversation that stayed in one role**

Ingrid writes technical manuals and keeps a personal proofreading helper. She opened a new local session in the desktop app, picked the helper right away for a quick check, and then found that the entire conversation kept its instructions and limited tools.

This is how Claude Code behaves in a local Desktop session. Her helper is a user-level subagent, a specialized assistant defined in `~/.claude/agents/`. An @-mention ordinarily tells Claude to run a subagent for one task. In a local Desktop session, however, typing `@` and selecting a user-level subagent before the first message makes the whole session run with that subagent's system prompt and tool restrictions.

When Ingrid plans an afternoon of proofreading, that is a quick way to set it up: she starts a local Desktop session, types `@`, selects the subagent, and then sends her first message.